# Worked example: merging Northwind in Claude Desktop on 3P

Dana uses Claude Desktop 20.12914.0 on third-party (3P), where replies come from her organization's own inference provider. She has a project named Northwind with its own instructions and a memory note called `contact.md`. She imports a project that is also named Northwind and also has instructions and a `contact.md` note.

**The choice.** Once the import finishes, the wizard's **Duplicates** step lists Northwind, because the two names match. It offers **Merge into existing** and **Keep separate**. With **Keep separate**, both projects would remain, the imported one would keep a numbered name such as **Northwind (1)**, and Claude Desktop would stop offering to merge it. Dana clicks **Merge into existing**. The imported chats and sessions move into her Northwind project, and the duplicate is removed.

**Memory.** Her disk isn't nearly full, so the merge copies the duplicate's notes, and new tasks and scheduled tasks use them right away. Her own `contact.md` is kept. Because her version is 20.12914.0 or later, the duplicate's note also comes over, under a new name such as `contact-2.md`.

**Instructions.** The imported instructions are shown in Northwind for review, which 20.10192.0 and later do even when the existing project has its own instructions. Claude keeps following Dana's original instructions and doesn't follow the imported ones yet. Northwind has a project chat, and for now the project opens without it. On the project's page, Dana finds the notice and clicks **Review instructions**, then edits and saves the text. Clicking **Use as is** would have accepted it unchanged. Either action makes Claude follow the imported instructions.